Inside the converter at a podcast hosting company sits a lookup table that grades each Anthropic security record as low, medium or high. Whenever the security team changes its mind about what is urgent, the developer edits the table and redeploys the converter.

Anthropic's mapping for Compliance API Security posture activities puts that judgment somewhere else. When converting to the Open Cybersecurity Schema Framework (OCSF 1.6.0, an open schema for security events), set `severity_id` to `1`, meaning Informational, on every event:

```json
{ "severity_id": 1 }
```

The value is the same for all of them, whether an attestation was `renewed` or `lapsed`. Priority is a property of the alert, and it is set in the detection rule that raises that alert. The developer can delete the table, write the constant, and move the team's urgency levels into its detection rules.